**Our agent goes live Monday and I never reviewed its environments or vaults. Is there a one-shot check against Anthropic's recommendations?**

Yes. Claude Code ships with the Claude API skill, and one of that skill's commands compares a Claude Managed Agents (beta) agent, plus the environments and vaults it uses, with Anthropic's guide to securing a Managed Agents deployment. Type this in Claude Code:

```text
/claude-api managed-agents-secure
```

Two preparations come before it. Bring Claude Code up to date, and set up the `ant` CLI for the workspace the agent belongs to, following the CLI quickstart. The command leaves your configuration untouched and returns a report of the settings to change.